`org_ip_restriction_created`, `org_ip_restriction_updated` and `org_ip_restriction_deleted` are the three activity types that the Compliance API uses for an organization's IP restrictions, meaning its IP allowlist. The first records that an IP restriction was created, the second that one was updated, and the third that one was deleted. All three are listed in the activity feed at `GET /v1/compliance/activities`.